`voice` is the Claude Code setting that turns on voice dictation and picks between hold mode and tap mode. `voiceEnabled` also turns on voice dictation, but it is the older single-key form. Both keys have the scope Any file, so they can go in `~/.claude/settings.json`, `.claude/settings.json`, `.claude/settings.local.json` or the managed settings that an organization deploys.